**I thought cache points only worked inside user messages. My users type something different every time, so is prompt caching useless for my Claude app on Amazon Bedrock?**

It can still help, because cache points aren't restricted to user messages. A cache point is the `{"cachePoint": {"type": "default"}}` part that tells Claude to cache its work on the preceding content, and you can also add one to your system prompt and to your tool definitions.

Those two locations are in fact the most common and most valuable places to cache. Reuse depends on identical content, and system prompts and tool lists rarely change between requests even when user input does. The usual rules still apply: at least 1024 tokens before the cache point, and a cache lifetime of 5 minutes.